**Directory grouping and the state word in agent view**

Grouping by directory changes how row summaries read in agent view, Claude Code's research-preview list of background sessions (`claude agents`). In that grouping, each one-line summary begins with the session's state as a colored word:

```text
Needs input · double jump or wall climb?
```

The default grouping is by state. There, the group header already names the state, so each row shows only its summary with no state word in front.